A head of translational research keeps a homemade document template for comparing preclinical studies, and her staff fill it in by hand from Benchling records. She wants to know what she would get if Claude wrote the comparison.

Using the Benchling connector, which pulls data directly from a Benchling workspace, Claude can produce a study comparison that includes:

- an overview of each study, with study ID, duration, animal model, and principal investigator
- a key differences table
- an explanation of how the studies differ
- the elements they share, such as formulation and analytical methods
- a list of key notebook entries
- a conclusion

To get one, she connects Benchling from Customize → Connectors, names the studies, and asks Claude to summarize their designs and differences, include a table, and link all notebook entries and sources.